**We've got a deal moving fast and a string of meetings coming up. Is Rogo meant for that kind of prep, or is it more about producing documents?**

It is meant for both. Besides building presentations and financial models, Rogo's Claude Marketplace listing says the platform helps users prepare for critical decisions. It names four ways of doing so: streamlining deal work, diligencing opportunities, answering investment questions and getting up to speed before meetings. A live deal with upcoming meetings matches the first and last of those directly. Rogo is a finance research platform powered by Claude.